A small accounting-software shop runs its bookkeeping agents with Docker Compose. After upgrading, a developer typed a new secret straight into the configuration and stored it nowhere else. The shop now wants to go back a version and retry the upgrade next month.

In a rollback of self-hosted Claude Managed Agents on Docker Compose, the first move is saving copies of `.env` and `compose.config.yaml` from the new Compose directory. Running the upgrade again overwrites both files, and they might contain the only copy of a secret, as they do at this shop.

Next, the developer opens `.env` and `compose.config.yaml` in the old Compose directory, the place where the stack ran before the upgrade. The rollback uses those older files because the old server can't start with a setting from a later release.